Students in an online chemistry class keep putting their own screens up in the middle of the lecture. The instructor asks the school's developer for one switch: off while he teaches, on during the question period. The classroom is a browser app built with the Zoom Video SDK for Web.

The method that matches a two-position switch is `stream.lockShare`, which takes a boolean. Passing `true` locks sharing so that only the host can share. Passing `false` unlocks it so that anyone can.

```javascript
await stream.lockShare(true);  // Only host can share
await stream.lockShare(false); // Anyone can share
```

This is a host-only method, so the switch belongs in the instructor's interface, where he is the host. On the student side, the partner-built Zoom plugin's screen-share guide advises checking `isShareLocked()` before attempting to start a share.